InvokeModel is the API through which Amazon Bedrock (bedrock-runtime) exposes keep-tail compaction, a Claude beta in which older turns are summarized and the latest turns follow the summary word for word. The feature depends on the beta `compact-2026-09-04`. On bedrock-runtime, an application supplies that beta in the body of the InvokeModel request. This placement is specific to the bedrock-runtime offering, which has its own set of supported models, including Claude Opus 5.6 and Claude Sonnet 5.6.